Three engineers at a game studio all need to manage the same Claude Gateway deployment. Their lead, Marcus, proposes checking Terraform's record of the deployed resources into the team repository so everyone works from one copy.

The Claude Gateway Terraform (Cloud Run) example in the anthropics/claude-code repository rules that out. That record is Terraform state, and the example warns that state holds secrets and must never be committed. For shared use, it lists a remote backend as a prerequisite. A backend keeps state shared, locked and out of git, and the example shows one on a `gcs` bucket:

```hcl
# backend.tf
terraform {
  backend "gcs" {
    bucket = "<your-tf-state-bucket>"
    prefix = "claude-gateway/cloudrun"
  }
}
```

Marcus adds this file with the studio's bucket name, and the three engineers share state through the bucket instead of the repository.